The `computer_toolset_20260801` entry, which enables the computer use tool in the Claude API, does not take display dimensions. Its basic declaration consists of the type alone:

```json
{
  "tools": [{ "type": "computer_toolset_20260801" }]
}
```

The coordinate system comes from the images instead. Positions that Claude uses for its desktop actions are expressed in the pixel space of the screenshots that the application returns.